Quoting a wedding menu takes a catering company's assistant almost a minute. Claude asks for the cost of one dish, waits, reads the answer, then asks for the next. That pattern is traditional tool use, where every tool call needs its own round trip through the model.

Programmatic tool calling on Claude Platform replaces it. A supported model such as `claude-sonnet-5-6` writes code that calls the caterer's tools inside a code execution container, a sandbox where that code runs. One script can price the whole menu, which means fewer model round trips, lower latency and fewer tokens in a multi-tool workflow.

To switch it on, the developer adds the code execution tool at version `code_execution_20260120` or later, and puts `"allowed_callers": ["code_execution_20260120"]` on the dish-cost tool. Claude Haiku 4.5 doesn't support the feature.